Passing `memory_id=mem.id` to the Python SDK's `client.beta.memory_stores.memory_versions.list` restricts the result to the history of one memory, a single text file in a Claude Managed Agents memory store (public beta). The store ID goes first as a positional argument. The result can be iterated directly, and each item is a memory version, an immutable snapshot that exposes `id` and `operation`:

```python
for v in client.beta.memory_stores.memory_versions.list(store.id, memory_id=mem.id):
    print(f"{v.id}: {v.operation}")
```